A building safety officer at a manufacturing plant asks the integration developer two questions. Can the emergency-call signage on the Zoom screens be updated from code, and can he get a list of what signage content exists?

The Zoom Rooms API has an endpoint for each. The Rooms reference file in the Zoom plugin for Claude, part of `anthropics/knowledge-work-plugins`, lists both under the Zoom Rooms tag:

```
PATCH https://api.zoom.us/v2/rooms/events            manageE911signage
GET   https://api.zoom.us/v2/rooms/digital_signage   listDigitalSignageContent
```

`PATCH /rooms/events` updates E911 digital signage. `GET /rooms/digital_signage` lists digital signage contents. The developer takes care with the first path, because it has no room ID in it. The similar-looking `PATCH /rooms/{id}/events` is a different operation, `ZoomRoomsControls`, used for Zoom Room controls. She confirms the scopes for both operations on the Zoom API Hub before implementation.